**Q: My MCP client fires several requests at once. One tool call came back with `requestState`, so should I attach it to everything else I send that server, like a session cookie?**

No. Under the Model Context Protocol proposal SEP-2322 (Multi Round-Trip Requests, created 2026-02-03), the `inputRequests` field, which lists what the server needs from the client, and the `requestState` field, an opaque string the client returns, affect only the client's next retry of the original request. They are not used for any other request running in parallel, such as a tool list or a different tool call. If a `get_weather` call returned them, they apply to the next retry of that call alone. For changes after the SEP was finalized, see the current MCP specification.